**The life of a tunnel token**

An MCP tunnel on Claude Platform (research preview) connects Claude to MCP servers inside a private network. The tunnel token is the secret that your tunnel stack, the software deployed in that network, uses to dial in. This timeline follows one token.

**Before deployment.** The tunnel is visible in the Claude Console but carries no traffic. That changes only when the stack is running in your network and has dialed in with the token; an active CA certificate must be registered on the tunnel as well.

**Retrieval.** With programmatic access, the stack fetches the token through the Tunnels API. In the manual flow, you open the tunnel's detail page, click the eye icon (**Show token**) beside **Token**, and use the copy icon to place the value in the stack's secret store. The organization's Compliance API activity log records every reveal.

**Use.** The stack runs under Docker Compose when it lives on a single host, or under Helm when it lives on a Kubernetes cluster. The choice does not constrain how the token arrives, because both deployments support programmatic access and the manual flow.

**Replacement.** Someone with the admin role clicks **Rotate token**. The current token becomes invalid, a new one is issued, and the rotation is logged alongside the reveals.

**Overlap.** Invalidating the token leaves already established cloudflared connections intact. This gives you time to redeploy the stack with the new value while the older connections drain. It also means that rotation alone does not cut off an open connection.